**Network engineer here. Which hosts do I allow for Design and Slides in Claude Desktop on 3P, and must I turn off `disableNonessentialServices`?**

In most setups you allow none. Design and Slides, the features that let users make designs and slide decks with Claude in Claude Desktop on third-party (3P), need no allowed hosts, with two exceptions:

- Your plugin marketplace, if you provide design systems (brand and style templates that Claude follows).
- The video sites, if users play videos on slides.

You can leave `disableNonessentialServices` on. Design and Slides work with that key on, but without videos.